**Q: I'm skeptical. If Claude missed my constraints while writing the article, why would asking it again in a separate request go any better?**

The second request gives Claude a different and narrower job. In the original prompt, Claude has to balance creating content with adhering to your constraints. In a separate revision step, it can focus entirely on the revision task.

This is a two-step chaining workflow: sequential requests where the second builds on the first. You aren't resending the same prompt. You provide the article Claude just wrote and add targeted instructions, such as "Find and remove all emojis." The content already exists at that point, so fixing the listed issues is the whole task.